Mei, a junior developer, calls her team's tunnel "staging" in conversation and is tempted to type that word into the URL when she asks the Claude API for its certificates.

The List Tunnel Certificates endpoint, `GET /v1/tunnels/{tunnel_id}/certificates`, identifies the tunnel by its ID. Its one path parameter, `tunnel_id`, is a string that holds that ID, which has the form `tnl_...`. Mei stores the `tnl_...` value in a shell variable and places it between `/v1/tunnels/` and `/certificates`:

```bash
curl https://api.anthropic.com/v1/tunnels/$TUNNEL_ID/certificates \
    -H 'anthropic-version: 2026-10-21' \
    -H 'anthropic-beta: mcp-tunnels-2026-06-22' \
    -H "Authorization: Bearer $ANTHROPIC_API_KEY"
```

The `anthropic-beta` header is required because the Tunnels API is in research preview, a stage in which it may change without a deprecation period.